A freelance consultant returns from a long break and wants to build a slide for a client. Her old routine was to open a bookmarked web address devoted to making visuals with Claude, and she asks a colleague whether it is still the place to go. It is not. The standalone site for Anthropic's Claude Design, at claude.ai/design, closed on December 14, 2026.

The closure applied to that separate site. Claude Design itself, where a person describes a visual and Claude builds a first version to refine, is now used in any conversation with Claude, including in Claude Code and the Artifacts tab, with all of its features. Anthropic's Claude Design product page points people to instructions for moving their work.